Kofi's home-renovation planner runs on the Claude API. He has asked Claude to summarize a sprawling conversation about budgets and contractors, the summary came back, and he is unsure where to put it so the planner picks up from there.

This is the last step of hand-built compaction, in which a summary takes the place of the old conversation. The Python sample function in the Claude Cookbook (published March 20, 2026) reads the summary from the first content block of the summarizing response and returns a new history made of a single user message:

```python
summary = resp.content[0].text
return [{"role": "user", "content": f"[conversation summary]\n{summary}"}]
```

Here `resp` is the result of the `client.messages.create` call that produced the summary. The line `[conversation summary]` labels the text. The returned list replaces Kofi's old messages entirely, so the exact wording and sequence of earlier turns are gone.